Say an agent should triage new issues every morning on a cron schedule. The Claude Managed Agents beta covers this kind of recurring work with scheduled deployments, which consist of deployments and deployment runs. Pausing is supported, and there is an auto-pause too. If you want a ceiling on what the recurring work costs, look to deployment budgets, the spend caps that exist for deployments.